No confirmation step stands between the agent and its GitHub MCP tools in this Python SDK example for Claude Managed Agents (beta):

```python
agent = client.beta.agents.create(
    name="Dev Assistant",
    model="claude-opus-5-6",
    mcp_servers=[
        {"type": "url", "name": "github", "url": "https://mcp.example.com/github"},
    ],
    tools=[
        {"type": "agent_toolset_20260401"},
        {
            "type": "mcp_toolset",
            "mcp_server_name": "github",
            "default_config": {
                "permission_policy": {"type": "always_allow"},
            },
        },
    ],
)
```

The server is registered under the name `github`, and the `mcp_toolset` entry refers to it by that name. What removes the confirmation is the permission policy `always_allow`, a setting reserved for an MCP server you trust.